**What files come out of the Claude Cowork board-deck workflow? Just slides?**

More than slides, if you ask for them. In Claude Academy's example, the prompt names three deliverables and Claude Cowork saves all three locally:

1. `q3-board-deck.pptx` is a 14-slide PowerPoint presentation with a narrative structure, speaker notes and anticipated board questions.
2. `q3-data-appendix.xlsx` is the supporting Excel appendix, with six tabs covering revenue reconciliation, customer retention, NPS trends, engineering velocity, pipeline and Apex partnership economics.
3. `q3-executive-brief.docx` is a two-page Word pre-read for executives.

The workflow runs with Claude Desktop, where you give Claude access to your local files.